Who watches for unusual usage, who hosts memory stores, and who keeps the server secure? With self-hosted sandboxes for Claude Managed Agents, the security model gives these jobs to Anthropic. They switch to the customer, together with the rest of Anthropic's share in that model, under the option where the customer runs the service (API, agent loop, and storage) in addition to the sandboxes. That option is self-hosted Claude Managed Agents.